**`get_weather`: a sample client tool definition for the Claude API**

`get_weather` shows the typical shape of a client tool definition, which describes a tool that the developer's code runs. It has a `name`, a `description` and an `input_schema` written in JSON Schema. The schema declares two string properties. `location` is listed under `required`, while `unit` is optional and limited by `enum` to two values.

```json
{
  "name": "get_weather",
  "description": "Get the current weather in a given location",
  "input_schema": {
    "type": "object",
    "properties": {
      "location": {
        "type": "string",
        "description": "The city and state, e.g. San Francisco, CA"
      },
      "unit": {
        "type": "string",
        "enum": ["celsius", "fahrenheit"],
        "description": "The unit of temperature, either 'celsius' or 'fahrenheit'"
      }
    },
    "required": ["location"]
  }
}
```